Asking a spoken question of the ElevenLabs and Claude voice assistant takes two presses of Enter: one to begin recording from the microphone and one to end it after the question is spoken. A reply in natural speech follows, and the loop can be repeated until Ctrl+C exits the program. This interaction belongs to the WebSocket Streaming Script of the ElevenLabs <> Claude cookbook in Anthropic's claude-cookbooks repository, launched with `python stream_voice_assistant_websocket.py`.